**A file from Claude appeared in OneDrive with writing turned off**

An IT administrator left every write option unselected for Claude's access to Microsoft 365. He then notices a spreadsheet in a budget analyst's OneDrive that Claude produced, and wonders whether a setting failed.

Nothing failed. In Claude for Government, the write permissions on the **Microsoft 365** card of the Config page govern only the Microsoft 365 connector. Cowork and Code follow a different path: there Claude can save files to a folder on the member's computer. When OneDrive syncs that folder, the saved files reach OneDrive without the connector writing anything.

Changing the selections under **Access** therefore has no effect on this route. The control that fits is the **Allowed workspace folders** setting, which limits the folders members can pick. The administrator uses it to restrict the choice to folders he is willing to have Claude save into.